`slack/` is a Claude Managed Agents quickstart that answers `@mentions` in Slack with a threaded reply. It runs as a stateless Bun webhook bridge, with no database and no held connection. A Slack event creates a session and stores the channel and thread in the session's `metadata`, and the handler acknowledges inside Slack's 3-second window. When the `session.status_idled` webhook fires, it reads that metadata back and posts the reply.